**Q: Halfway through a Claude guide I hit a word I couldn't define. Where can I check what it means without leaving Anthropic's site?**

Open the Claude Platform Glossary at https://platform.claude.com/docs/en/about-claude/glossary. It collects key terms and concepts for working with Claude and language models. That scope has two parts: terms tied to Claude itself, and concepts that concern language models more broadly. You therefore don't need to know which of the two your word belongs to before looking it up. The Glossary is one of the five Claude Platform learning resources, along with the Quickstarts, Courses, the Claude Cookbook and the use case guides, and it is the one devoted to terminology.